Delegating real, multi-step work to Claude, beyond what happens in chat, is the purpose that Anthropic gives to one mode of Claude. That mode is called Cowork. Anthropic characterizes it this way in the description of its introductory webinar, "Cowork Workshop: Foundations", where the topics include what Cowork is and how to delegate a piece of work to it end-to-end.